Halfway through adding a new analyst to his consultancy's Claude Team plan, Tomás realizes that every spot is already taken. He is the plan's Owner and wonders whether he must abandon the form, go pay for more room elsewhere and start over.

He can carry on, because a Claude Team plan allows seats to be purchased while adding a new member. Tomás picks the seat type for the analyst, and if all seats of that type are assigned, he is prompted to purchase one. Buying seats is limited to Owners and Primary Owners.

One limit applies to this route: the seat type selector shows only seat types that the plan already owns. If the consultancy has only Standard seats, Premium won't be listed there. Tomás would first add a Premium seat through Organization settings > Organization and access.